**Timeline: when the Zoom plugin's upkeep tasks come due**

The preflight runbook for the `general` skill in the Zoom plugin for Claude (partner-built, in Anthropic's knowledge-work-plugins repository) attaches several tasks to particular moments in the life of an integration and its skill files.

**While several Zoom products are being combined.** Use-case assumptions should be kept explicit. Identifiers that cross systems, namely meeting, session, call and engagement IDs, should be stored so that activity can be traced.

**Before release.** According to the runbook, SDK and API names can drift by version. Current names are to be validated against the docs or raw-docs at this point. The runbook also asks for documented fallback behavior covering the case where API names or fields drift between versions.

**Whenever a skill is renamed or moved.** Stale route links, meaning links that still point to a skill's old name or location, should be removed.

**After each major SDK/API update cycle.** Compatibility notes should be refreshed.

**As a standing practice.** References to `.env` keys stay centralized in the environment variable reference docs.

**During a preflight, before deep debugging.** Three quick probes check the state of things:

- The routing matrix still points to existing `SKILL.md` files, `SKILL.md` being a skill's entrypoint.
- Use-cases include at least one concrete implementation chain.
- The OAuth/scopes guidance matches the current Zoom Marketplace app model.